**I wanted 50 subscribers against my stdio server, with a warm-up, using `--load-subscribe` in the MCP Inspector. Also, does one bad session kill the whole run?**

Two parts of that plan won't work. A fan-out run with more than one subscriber needs a server reached over HTTP or SSE, so stdio limits you to a single subscriber. Warm-up is out too: `--load-subscribe` can't be used together with `--load-warmup`, `--load-connections`, `--load-churn`, `--load-open-loop` or stepped load.

A bad session doesn't end the run. If a session can't open, or can't subscribe to the resource, the Inspector adds it to the `failed` count and carries on with the sessions that succeeded. Note that the extra subscriber sessions authenticate with stored credentials only.